To look up an MCP tunnel on Claude Platform after it has been archived, filter the list on the MCP tunnels page of the Claude Console. Two filter values display archived tunnels: **Archived** and **All**. Seeing a tunnel there does not mean it works, because an archived tunnel no longer accepts connections and archiving cannot be reversed. MCP tunnels are in research preview and serve to carry traffic to MCP servers hosted inside a private network.